**Q: Do Curative's agents remember earlier deals?**

One does not and another does. Gwen, the agent on Claude that negotiates provider contracts for the health insurer Curative, is kept isolated: a single run sees one provider and carries no memory across deals. Brad, Curative's sales agent, does keep memories. Curative says that works but needs care. CEO Fred Turner described the risk: "You can end up making notes that are wrong and then get into these doom loops, where it has a bad memory that can never be cleared." Keeping each run isolated is one of the lessons that Curative draws from building agents that negotiate with people.